**`text` blocks between tool calls on Claude Opus 4.8 and Claude Opus 5**

`text` blocks carry whatever Claude Opus 4.8 or Claude Opus 5 writes between one tool call and the next. Claude Fable 5.2 places that narration in progress-update `thinking` blocks, with no more than one ahead of each tool call. An interface that shows the narration needs two changes when it migrates from either Opus model. It sets `thinking.display` to `"updates"`, a beta value, or to `"summarized"`, and it renders the `thinking` blocks that have content, skipping the empty ones.